**Q: Claude Tag's answers in our channel are kind of bland and could apply to any team. Should I rewrite my prompts?**

Check its access first. When Claude Tag's replies feel thin or generic, the likely cause is that Claude can't reach the tools your work lives in. The fix is to ask whoever manages Claude Tag for the channel to connect those tools to this channel, since only admins and channel managers can add connections. You can see which connections are listed on the channel's settings page, opened with the Configure link under any Claude reply. Your own connectors can also cover the requests that you make yourself, where that option is available to your organization.